The validate-data skill in Anthropic's Data Analyst plugin ends its review by rating the analysis on a three-level confidence scale. "Ready to share" means it is methodologically sound, calculations are verified, caveats are noted, and only minor, non-blocking suggestions remain. "Share with noted caveats" means it is largely correct but has specific limitations or assumptions that stakeholders must be told, and the required caveats are listed. "Needs revision" means specific errors, methodological issues or missing analyses should be addressed before sharing, with required changes listed in priority order.